Fundamental research and the building of investment tools were the two uses of Claude reported in a Sep 10, 2026 article among Anthropic's enterprise announcements. Developers handled the tool building with Claude Code, while portfolio managers and analysts did the research with Claude and Claude Cowork. The firm described was T. Rowe Price.